The Titan Email plugin connects Claude to a Titan business email account, and its tools for folders, labels and rules include five entries. Three of them start with "create": `createFolder`, `createLabel` and `createRule`. Two start with "get": `getRules` and `getRecurringRules`. The plugin's Claude marketplace listing says that Claude can create folders and labels and set up mail filter rules in the account.